When skills or the Add option is not visible to an individual user in Claude.ai, the setting to check is "Code execution". Searching Settings for that term finds it, and it needs to be turned on. Members of a Team or Enterprise plan take a different route and contact their team admin. This check applies when uploading the zip file for the Scientific Problem Selection skill.